**Region and project: where do those go for Google managed Claude in Rust?**

They go on the builder that belongs to the `vertex` module. To reach Claude Models on Google Cloud (Google managed) from the Anthropic Rust SDK, which is in beta, first turn on the `vertex` Cargo feature with `cargo add anthropic --features vertex`. Then import `anthropic::platforms::vertex` and build the client with `vertex::ClientBuilder`:

```rust
use anthropic::platforms::vertex;

#[tokio::main]
async fn main() -> anthropic::Result<()> {
    let client = vertex::ClientBuilder::from_env()
        .region("global")
        .project("my-project")
        .build()?;
    Ok(())
}
```

Replace `my-project` with your own project. The Anthropic managed version of Claude Models on Google Cloud is a different platform entry, with the `google-cloud` feature and the `google_cloud` module.